**Q: To make my sweep runner restartable, I skip any configuration whose results file already exists. That's enough, isn't it?**

It isn't, because a crash can leave a half-finished file behind. The eval-audit-and-sweep guide in anthropics/cwc-workshops skips a cell (one model-and-settings combination) only when its results file contains the expected number of examples. A restarted run then neither re-pays for finished cells nor accepts incomplete ones. The guide has two more tips for evals that are CLIs, where the wrapper usually becomes a subprocess launcher. Look for an existing `--save-to` or `--output-dir` flag before resorting to diffing a results directory. Read tokens and cost from the harness's own results file instead of re-deriving them from price tables, since many harnesses already record per-turn `usage` and a computed cost.